Running the same tool twice is a risk when a client reconnects to a Claude Managed Agents session and reads the full history with `events.list()`. Before starting any call from that history, check two things: whether a result for it exists, and whether your own record marks it as started. Leave the call alone if either is true, and answer every tool call for which neither is.